`/headcount-recon` is a custom skill that you create in Claude Cowork to run headcount reconciliation with your own standards. First tell Claude your rules for the task, such as your break categories (the types of differences to report) and your loaded-cost assumptions. Then send:

```
Make what we've done in this task so far into a skill called /headcount-recon.
```

Review the skill, and save it if Claude has not already done so. It applies your standards from then on.